**Where to set `autoModeRules`**

`autoModeRules`, the Claude Desktop on 3P key that gives the Auto mode safety classifier your organization's trust, allow and block rules, is set where your devices get their configuration. One case needs care: a device on the Enterprise Admin Console's configuration ignores the key from the other sources. For such devices, set it in the admin console.